A choir's library tool keeps concert programs as PDF files on disk, and a volunteer has been judging their size by page count before asking Claude for summaries. Claude's token counting endpoint gives an estimate in tokens instead, before any message is sent.

The file has to travel as base64 text, because this endpoint does not support `url` or `file` document sources. The Python script opens the PDF in binary mode, encodes it, and sends a `document` block followed by a `text` block to be counted for Claude Opus 5.6:

```python
import base64
import anthropic

client = anthropic.Anthropic()

with open("/path/to/document.pdf", "rb") as pdf_file:
    pdf_base64 = base64.standard_b64encode(pdf_file.read()).decode("utf-8")

response = client.messages.count_tokens(
    model="claude-opus-5-6",
    messages=[
        {
            "role": "user",
            "content": [
                {
                    "type": "document",
                    "source": {
                        "type": "base64",
                        "media_type": "application/pdf",
                        "data": pdf_base64,
                    },
                },
                {"type": "text", "text": "Please summarize this document."},
            ],
        }
    ],
)

print(response.json())
```

The printed JSON carries `input_tokens`. The Messages API's PDF requirements apply to the counted file as well.